Two test fixtures for a museum audio-guide generator behave identically when they shouldn't. In one, a property of the Claude API response is explicitly `null`; in the other, it is left out. The Go code checks `.Valid()` on the property's metadata and gets false for both.

In the Anthropic Go SDK, `.Raw()` separates these cases. It is called on an entry of the response's `JSON` metadata field and returns the property's raw JSON text. An explicit null yields `"null"`, which equals `respjson.Null`. A missing property yields the empty string, which equals `respjson.Omitted`. Anything else comes back as its JSON text.

For an illustrative struct `res` decoded from `{"owners": 1, "name": null}`:

```go
res.JSON.Owners.Raw()                  // "1"
res.JSON.Name.Raw() == respjson.Null   // true
res.JSON.Age.Raw() == respjson.Omitted // true
```